A Files API `file_id`, the identifier returned when an image is uploaded, keeps Claude API request payloads small however many images pile up in a conversation. This matters in multi-turn conversations and agentic workflows, where every request resends the full history. Base64-encoded images would put their complete bytes into the payload on each turn, which can significantly raise request size and latency. Amazon Bedrock and Google-managed Claude Models on Google Cloud support base64 sources only.